Claude profile fields each have their own limits. The name is optional, runs up to 50 characters, and can't contain an @ sign. The bio holds up to 280 characters. Links are limited to one each for X, Threads, GitHub, and a website. For the photo, click your picture to upload a PNG, JPEG, or WebP file up to 10MB, or choose an avatar; this is also your Claude account photo. Changing the name, bio, or links requires a paid plan. Claude profiles are in beta on Ultra plans.